A team on Amazon Bedrock that wants a Fable model to pick up a long response where it stopped finds Claude Fable 5.1 and Claude Fable 5 on the list, outside AWS GovCloud, and nothing newer. To get the same Messages API beta, Resumable Messages, with Claude Fable 5.2 on AWS, the team has two listed choices. One is Claude Platform on AWS. The other is Amazon Bedrock (bedrock-runtime), which supports InvokeModel but not Converse and excludes GovCloud.